**Q: Help! Nobody with admin rights can get into our Claude organization this morning. I've tried, my boss has tried, and every login fails at the SSO step. What do we do?**

Contact Anthropic Support, and send the message from the email address of an Owner or Primary Owner of the organization. That is the recovery route when none of your Owners or Admins can sign in. If you don't hold one of those two roles, ask someone who does to write from their own address.

Support will verify your ownership of the organization and help you regain access, after which you can correct the single sign-on (SSO) configuration. SSO is available on Team plans, Enterprise plans and Claude Console organizations.